# Scheduling the work: what can start early when offering ZDR on Claude

A project plan for offering zero data retention (ZDR) to end customers (the customers whose requests a company runs on Claude) has one end point and several tracks.

**The end point.** All setup is due before any end customer is offered ZDR on the covered Claude models. If Anthropic gave the company a later date for a particular model, that date becomes the deadline for that model. The terms may still need to be accepted ahead of it.

**Track 1: the terms.** This track can begin right away, since the other two don't have to be finished before the company gets the terms.

- Identify an admin who can accept them in Anthropic's Verification Portal.
- If the company accepted ZDR terms before, ask the Anthropic account team whether new ones are needed. On Amazon Bedrock, having accepted the version the portal currently shows means no second acceptance.
- Look under **Platform Zero Data Retention terms** at https://portal.anthropic.com/programs/platform-terms.
- If nothing is listed, ask the account team whether the company can offer ZDR, which terms apply and how to accept them. Without an account team, ask sales at https://claude.com/contact-sales.

**Track 2: the organization.** Set up an organization for end-customer traffic, and determine whether the company's own Claude usage needs a different one.

**Track 3: user profile IDs.** Requests for end customers who are offered ZDR must carry a user profile ID. Create the user profiles, attribute requests to them, and then check the traffic. On a cloud platform, check what to link first.

Finishing track 3 does not settle eligibility. A customer with a user profile still has to be an eligible business customer on the models the terms cover.